The values `"aws"` and `"google_cloud"` of the `platform` argument share three restrictions in the Anthropic Terraform provider (beta). The first value targets Claude Platform on AWS, and the second targets Claude Models on Google Cloud (Anthropic managed). With either one, the provider refuses `organization_id` and `profile`, authenticates with the cloud's own credentials instead of Claude API credentials, and offers fewer resources. The Terraform provider docs on platform.claude.com are the place to check what remains available.